**Technical briefing: the systems behind Tidio's Lyro agent**

Lyro is the Claude-powered AI agent that Tidio offers to e-commerce businesses. Anthropic's customer story describes four parts of its design, largely in the words of Tidio CTO Marcin Gwizdała.

**Customer-facing work.** In live chat, Lyro replies within 5-20 seconds. For email support, it relies on Claude's reasoning to handle complex issues that call for specific actions. Gwizdała said that function calling in Claude models helped understand constraints and make plans; the story does not specify model versions.

**Agents behind the scenes.** Tidio built a system of agents, meaning different Claude instances that work together out of the customer's view. "One agent rates the conversation, another summarizes it, creating a network of specialized AI processes," Gwizdała explained.

**Routing between providers.** API capacity was a challenge, and Tidio addressed it with dynamic routing. The system automatically selects between two options, the native Anthropic API and Google Cloud's Vertex AI. It bases the choice on performance metrics from the past 30 minutes, with the aim of keeping response times optimal.

**Self-learning loops, in development.** When the story was published, Tidio was building loops in which Claude analyzes past interactions and returns what it finds to the knowledge base. Gwizdała described the rule: "If a question and answer look repeatable, we extract it as knowledge and put it into the agent to create a continuously improving system." The company's wider goals at that time were 80% automation rates and growth into a multi-channel help desk solution.